Kenji is building an interactive art installation in the browser. Remote visitors' camera feeds will be drawn onto moving shapes, nothing like an ordinary call grid. He asks whether Zoom's ready-made call interface is the right starting point.

By the guidance in the partner-built Zoom plugin (anthropics/knowledge-work-plugins repository), it is not. The plugin's `ui-toolkit/web` skill covers the Zoom Video SDK UI Toolkit, a pre-built video UI library, but it recommends the raw Zoom Video SDK instead in four cases: when a developer needs complete custom UI control, is building a non-standard video experience, needs access to raw video/audio data, or wants to build their own rendering pipeline.

Kenji's installation is a non-standard video experience with its own rendering, so the skill points him to the raw Video SDK. It recommends the UI Toolkit for developers who want a complete solution quickly with standard features.